**My subagent clearly has the web fetch tool, yet every single call errors with "no domain is permitted". If nothing is allowed, shouldn't the tool just disappear?**

It doesn't get removed. In a Claude Managed Agents (beta) multiagent session, the `allowed_domains` lists that apply to an agent are enforced together, and a host must be covered by all of them. When those lists share no domain, the web tool (`web_search` or `web_fetch`) remains available to that agent, but no call can succeed. Each one comes back as a `url_not_allowed` error with `no domain is permitted` in its text, and the tool description gives the model that same information.

Compare the subagent's list with its caller's list and with the session agent's current list to find the mismatch.